Stale, clean and already pushed: those are the conditions that describe which git worktrees get reaped as part of keeping the disk from filling on a Mac running Claude Code agents. Removing worktrees that meet all three conditions is a function of MSApps Mac Agent Hygiene, a plugin listed in the Claude marketplace.